**Q: My eval's grading call to the Claude API says "respond with only JSON", and the parser sometimes chokes on the result. Do I need a stricter prompt?**

Switch to structured outputs. Free-text JSON requested through prose fails on unescaped quotes in the judge's explanation often enough to matter. The judge here is the Claude call that scores your app's output and explains the score.

Structured outputs let you supply a JSON schema for the response through the request's `output_config.format` parameter. With a schema, the parse is deterministic when the response's `stop_reason` is `end_turn`. That guarantee is tied to `end_turn`, so check `stop_reason` on the judge's response before relying on the parse.